`allowed_tools=["Bash", "Read"]` is the `ClaudeAgentOptions` setting that the Claude Cookbook tutorial "The chief of staff agent" (September 12, 2025) adds when configuring a Python Claude Agent SDK agent to run scripts. It appears together with `model`, `cwd` and `setting_sources`. The query then names the script to use and supplies its input values.

```python
from claude_agent_sdk import ClaudeAgentOptions, ClaudeSDKClient

MODEL = "claude-opus-5-5"
async with ClaudeSDKClient(
    options=ClaudeAgentOptions(
        model=MODEL,
        allowed_tools=["Bash", "Read"],
        cwd="chief_of_staff_agent",
        setting_sources=["project"],
    )
) as agent:
    await agent.query(
        "Use your simple calculation script with a total runway of 2904829 and a monthly burn of 121938."
    )
```